A 40-page document processed by Claude in seconds changed minds quickly at Jamf, according to Anthropic's customer story about the Apple device management company's adoption of Claude Enterprise. The people persuaded were employees with compliance reviews or policy research to do. Communications drafting converted initially skeptical staff most often, and close behind it in second place came this trigger, heavy document loads.